**A call in my history has a "job started" result and two later updates. What should it look like as an ordinary call?**

It should have one final result, sitting where "job started" is now. For a Messages API conversation:

1. If the call is still running, wait for its final result or end the call yourself.
2. Replace the first result with one final result holding the output Claude should keep, minus any wording about the call running.
3. Delete the two late results and any `user` message left empty.
4. If Claude's response is now last in `messages`, add a `user` message after it.

These edits invalidate the prompt cache from the first edited message and can fail the prefix check when responses have thinking blocks.